**Uploads that an Inference hooks server never sees**

Some uploads in a Claude Enterprise organization never reach its AI security server, even with the beta file checks of Inference hooks turned on. A file above the size limit is one that Anthropic can turn away by itself, and a file outside a file check's coverage is one that it can pass along; neither case generates a file frame. A third case arises when content must be sent but Anthropic is unable to read the file. No frame goes out then either, and the outcome is determined by the organization's **Failure handling** setting.